**Q: I keep seeing ads from a fund that says regular people can't buy Anthropic, but if I put money in with them they'll get me in. It sounds clever. How are they managing that?**

Anthropic is aware of investment funds that claim to give indirect access to its stock. Their marketing often runs along the lines of "You can't invest in Anthropic directly, but invest with us and we'll get access for you." According to Anthropic, such funds are most likely relying on mechanisms that try to get around its transfer restrictions. Those restrictions, found in Anthropic's bylaws, void any sale or transfer of its stock, or of an interest in it, that the Board of Directors has not approved. Anthropic's advice is to assume an offer of indirect participation is invalid.